**How Claude interprets "9am" in a Slack schedule request**

When you ask Claude to post "every weekday at 9am" without saying which 9am, it falls back on the timezone in your Slack profile. Stating it explicitly, for instance "every weekday at 9am Pacific", removes the ambiguity, which matters because the underlying schedule is kept in UTC. Afterward you can check what was actually set, keeping in mind that the times displayed are UTC ones. In Claude Tag, the command that shows a channel's routines and their schedules is:

```text
@Claude !scheduled
```